**`has invalid keys`**

A log message such as `'server' has invalid keys: {setting}` in self-hosted Claude Managed Agents means that the release you're starting has no setting by that name. Delete the setting that the message names and run the same command again. On Kubernetes, settings are under `server.config` in the server values file.